A Linux Qt application that displays Zoom Video SDK video needs a place where raw YUV frames arrive and become Qt images. The partner-built Zoom plugin (anthropics/knowledge-work-plugins), in its SDK Wrappers and GUI Integration guide, does this by subclassing the SDK's `IZoomVideoSDKRawDataPipeDelegate`. The overridden method `onRawDataFrameReceived(YUVRawDataI420* data)` turns each incoming frame into a `QImage` with one call:

```cpp
QImage frame = convertYUV420ToRGB(data->getBuffer(), data->getWidth(), data->getHeight());
```

The subclass that holds this override is named `VideoCallback`.